After editing a server address in one config file, a DevOps contractor finds that the agent can no longer authenticate to the error tracker, although the saved sign-in is untouched. In the Sentry autofix quickstart in anthropics/claude-quickstarts, the Sentry MCP server's URL appears in three places that must hold the same string: `mcp_servers[].url` in `agent.yaml`, `SENTRY_MCP_URL` in `src/fixer.ts` (which `src/sentry-login.ts` imports), and the URL that `agents/setup.sh` greps for. The Claude Managed Agents platform matches vault credentials to MCP servers by URL, so all three have to change together. A credential URL that does not match `agent.yaml` is one listed cause of `mcp_authentication_failed_error` on the first fix, and the quickstart's advice is to check that the URLs match.